# Preserved records and safety screening metadata: a side-by-side comparison

For Claude customers who use customer-managed encryption keys (CMEK), two kinds of record can be held under Anthropic-managed encryption rather than the customer's key. They are easy to confuse.

| | Preserved records | Safety screening metadata |
|---|---|---|
| What it is | Specific records that Anthropic may preserve in three narrow cases | Records derived from Anthropic's automated safety scans |
| Examples | Material reported to NCMEC under 18 U.S.C. § 2258A | Pattern identifiers, match indicators |
| Encryption | Anthropic-managed | Anthropic-managed |

**Preserved records** depend on a trigger. Legally required retention is one, and the NCMEC material in the table is its example. Exigent risk of serious harm is another, illustrated by CBRNE weapons development, offensive cyberattacks, and imminent threats of violence. The remaining trigger is a violation of Section D.4 of Anthropic's Commercial Terms of Service or equivalent terms in another applicable agreement with Anthropic. Outside of CSAM screening, a human reviewer must explicitly decide to preserve, and the preservation follows Anthropic's retention policy for commercial data.

**Safety screening metadata** comes from automated scans and is not conversation content. Revoking the customer's key doesn't make it unreadable.

Two short cases show the distinction. A match indicator produced by an automated scan is metadata, and it can still be read after key revocation. A record kept because of an imminent threat of violence is a preservation under the exigent-risk case, and unless it arises from CSAM screening, it needs a human reviewer's explicit decision.